**Top-level shape of a Security posture response**

*I'm defining a type for the Compliance API's Security posture results. What sits at the root of the JSON?*

The root object has five fields. `type` is a string that is always `security_posture`. `organization_id` is the organization's UUID. `evaluated_at` is the RFC 3339 UTC time at which every control was evaluated. `comments_status` is a string reporting whether attestation comments, the notes saved with attestations, were read; `not_enabled` is one value it can take. `controls` is an array of control objects and is never empty. The four string fields look like this:

```json
"type": "security_posture",
"organization_id": "91012d09-e48b-438e-a489-1bebfd8fa6f9",
"evaluated_at": "2027-02-09T09:00:02.417305Z",
"comments_status": "not_enabled"
```

The per-control details, such as status and rating, live inside the `controls` entries.